Questions about Korean law can take several forms: which provisions apply, how they are interpreted, which Supreme Court or lower court precedents are similar, and how an opposing claim might be countered. The Claude marketplace listing for SuperLawyer, a plugin from Law&Company, says that the SuperLawyer MCP server handles all of these. By the listing's description, its answers on statutes and case law come with cited sources.